Legal and tax professionals who need to pull expert knowledge together and give clients comprehensive advice are the users of an AI platform that is powered in part by Claude, Anthropic's model, deployed in Amazon Bedrock. That platform is CoCounsel, and the company behind it is Thomson Reuters. Anthropic's case study classifies Thomson Reuters as a large company in the legal industry, located in North America.